**Ruby + Claude streaming: WebSockets? And how do I see which events arrive?**

The Anthropic Ruby SDK streams over Server-Sent Events (SSE). Call `anthropic.messages.stream`, passing `max_tokens`, `messages`, and `model`, then iterate the returned stream with `each`. Every item has a `type`, so printing it shows the sequence of events as the Claude API sends its response:

```ruby
anthropic = Anthropic::Client.new
stream = anthropic.messages.stream(
  max_tokens: 1024,
  messages: [{role: "user", content: "Describe a lighthouse"}],
  model: Anthropic::Model::CLAUDE_OPUS_5_6
)

stream.each do |message|
  puts(message.type)
end
```

This example streams from Claude Opus 5.6. Note that it prints event types only, not the reply's words.